Claude Chat is the Claude web and desktop app at Claude.ai, also available on mobile. It is a chat interface for conversational drafting, research and analysis, intended for all legal staff. An associate might use it to summarize a deposition transcript or to pressure-test an argument before pulling it into a brief. Each conversation is its own session, so Anthropic's guide for the legal industry describes Chat as suited to one-off tasks rather than ongoing matters. New users often start there.